**MCP Inspector, client configuration and the MCP Registry**

MCP Inspector tests a Model Context Protocol (MCP) server's tools, resources and prompts interactively. It belongs to the test-and-ship work that follows once an agent has scaffolded the server and the developer has iterated on tool descriptions and error handling. That work also includes wiring the server into an MCP client through local or remote configuration, and publishing it to the MCP Registry so that it becomes discoverable.